To trace what Claude's review found on a change, which fixes followed, how the findings were rated and what approvals were given, look in the PR history, where all four are logged. Every pull request is also reviewed under the same policy, the one written in `REVIEW.md`. For these reasons the AI-native SDLC playbook treats the PR itself as the audit record.